**Done reviewing a Safety Case, and now my normal requests fail. How do I undo the CLI sign-in?**

I signed in on Claude Platform with the `flagged-messages` profile to read flagged messages through the beta Safety Cases API.

**Answer:** That sign-in left `flagged-messages` as the active profile on your computer, and its `flagged_messages:read` token is good only for reading flagged messages. Other requests using it fail. Log out of the profile:

```bash
ant auth logout --profile flagged-messages
```

After that, switch back to the CLI profile you were using before. If `flagged-messages` is the only profile you have, there is nothing to return to, so use this command in place of the first one:

```bash
ant auth logout --all
```